A team lead whose bank uses many client-specific templates asks which slide rules stay fixed whatever template is in play.

The pitch-deck skill of the Pitch Agent plugin, in Anthropic's financial-services repository, lists six MUST requirements that it calls non-negotiable regardless of template. All text must have sufficient contrast with its background. Tabular data must be actual table objects, not tab-separated text. Pasted charts and tables must fill their designated area. Formatting must be consistent, with matching bullets within a section and the same font size for same-level boxes. All content must stay within the slide edges. Finally, no placeholder formatting may remain: colored instruction boxes are removed, and the main body uses dark text on a light background per the template.

Font ranges and rounding conventions in the same skill are typical values that adjust to the template, while these six do not.